Volunteers at a community library run a helper script that looks up the book-recommendation agent, and its developer wants a failed lookup to give them the readable explanation instead of a whole error object. She has been drafting a `sed` expression to cut it out.

The Anthropic CLI can shape failures by itself. `--transform` extracts fields from a successful `ant` response, and `--transform-error` does the same job for an error. This request for a Claude Managed Agents agent uses a nonexistent ID and extracts just the error message:

```sh
ant beta:agents retrieve --agent-id bogus --transform-error error.message -r
```

The method, URL and status of the failed request go to stderr. Where the message lands depends on the version: stderr from `ant` 2.17.0, and stdout before that.